**Q: Is there anything for Claude that helps figure out why my site is doing poorly on Bing?**

Yes. The Claude marketplace, under claude.com/marketplace/plugins, lists a plugin called Bing Webmaster Tools - Automations.app. Its listing describes three jobs. The plugin analyzes Bing search performance, it diagnoses index and crawl issues (problems with how the search engine fetches pages and adds them to its index), and it prioritizes fixes in three areas: sitemaps, backlinks and content. A sitemap is a list of a site's pages for search engines, and a backlink is a link to the site from another site. The plugin works with authorized data or exports.